**`values.yaml` edits that complete a forward proxy rollout**

`values.yaml` holds the chart values of a Helm install of a Claude Enterprise MCP tunnel, including its egress policy. For a running stack whose HTTP forward proxy was added under `mcpServers`, the file gets a final round of changes:

1. Put the forward proxy's IP ranges and port in `networkPolicy.egress.anthropic`.
2. Delete the forward proxy, and nothing else, from `networkPolicy.egress.mcpServers`.
3. Apply the change to the running tunnel stack.

Start these steps only once the tunnel client's `doctor` check has confirmed that each pod uses the forward proxy.